The `ANTHROPIC_GOOGLE_CLOUD_*` environment variables select a project and a workspace for Claude Models on Google Cloud (Anthropic managed). Export these two, and the beta SDK client and the `ant` CLI pick them up:

```bash
export ANTHROPIC_GOOGLE_CLOUD_PROJECT="my-project-id"
export ANTHROPIC_GOOGLE_CLOUD_WORKSPACE_ID="wrkspc_01AbCdEf23GhIj"
```

Replace the sample values with your Google Cloud project ID and your workspace ID. An `ant` version that doesn't support this offering ignores both variables.